The owner of a small tooling shop runs his orders through a little-known program and has no design software at all. He expects a menu of big brands with nothing that fits him.

The Systems step of the Claude for Manufacturing onboarding interview offers no such menu. The `onboarding` skill has Claude ask one open question per category:

> "First, what you run. What do you use for orders and invoicing?"
>
> "What do you use for design or CAD, if anything?"
>
> "What do you use for maintenance, if anything?"
>
> "And for documents and email?"

Claude is told to name no product as an option, because a list of examples reads as the plugin's preference. The person types what they actually run. Any name is accepted, and so is none, which covers the owner's CAD answer.